A cloud engineer at a sporting goods chain has designed his team's chatbot around Google Cloud's own built-in tools. He reads that Anthropic now runs a Claude service on Google Cloud and wonders whether he ought to move over to it.

Anthropic's guidance points him to the other path. According to Anthropic's announcement of October 22, 2026, Claude Models on Google Cloud (Google managed), the offering in which Google is the data processor, remains the best choice for three kinds of customers: those who need Google Cloud as the data processor, those who have strict regional data residency requirements, and those who want native Google Cloud integrations like Model Armor or Agent Engine. The engineer belongs to the third group. The newer offering, Claude Models on Google Cloud (Anthropic managed), is best for customers who want full Claude Platform feature parity, Anthropic says.